A custom tool lets an agent in Claude Managed Agents use a non-MCP API or a CLI without holding its credential. You declare the tool on the agent, and your orchestrator (the process reading the session's SSE stream) performs the authenticated call. The container never sees the key. The pattern applies when the call needs an API key, a token or a service-account credential that you can't or don't want to hand to a vault. In cloud environments, check first whether a vault `environment_variable` credential covers the need.